Kwame runs a print shop and has four quotes for new scheduling software. Setup time matters most to him because the busy season is close, yet his draft request says only "compare these."

Anthropic's Claude Cowork product guide advises defining the criteria up front when asking Claude Cowork to compare options. If the user doesn't, the guide says, Claude Cowork will pick reasonable ones, "but they may not be your reasonable ones." Each criterion becomes a column in the comparison spreadsheet, so the list decides what the table shows.

The guide's vendor example spells its criteria out: price, implementation timeline, what's included, what's extra, SLAs and references. Kwame does the same, writing implementation timeline into his request along with the other points he cares about, so the comparison reflects his priorities.